**Q: My team wants Claude helping on our GitHub pull requests. I keep seeing "Code Review" and "the GitHub Action" mentioned. Are those the same thing?**

They are two separate options. Code Review is a managed, Anthropic-hosted service for Team and Enterprise plans: you turn it on, and it posts findings on your pull requests as inline comments. The Claude Code GitHub Action (`anthropics/claude-code-action@v1`) is something you wire up yourself in a GitHub workflow.

For PR reviews, pick Code Review, which is also the place to start. Move to the action once you need Claude to do something in CI instead of only commenting on it, such as implementing a change requested in a comment or producing a scheduled report.